**Case study: a monthly usage report by team**

A platform engineer at a Claude Enterprise organization builds an October report of token usage per team. The company's tooling calls the legacy `GET /v1/organizations/analytics/usage_report` with a `read:analytics` API key; new integrations use `GET /v1/organizations/analytics/usage`.

He groups by `rbac_group_id`, the RBAC group (team) that usage is attributed to. The IDs come in the tagged `rbac_group_...` spelling, matching the activity resources, so one team keeps one ID across his data and the value works as an `rbac_group_ids[]` filter. One row has a null ID. It is the single unassigned row, for users who were in no group on that UTC day.

His first draft sums the team rows and gets too large a number. The cause is any-membership semantics. If a member of both Design and Research generates 1,000 output tokens, each team's row includes all 1,000, so the two rows show 2,000 between them. He runs the same query without `group_by[]` and uses that result as the true org total.

Midway through one pull, a request returns HTTP 410. His loop was correct: while `has_more` was true it passed the opaque `next_page` cursor as `page` and left the other parameters unchanged, and it would have stopped when `has_more` was false and `next_page` null. The cursor had expired after the underlying data refreshed, so he discards the partial pull and restarts from the first page.

The figures he pulled on November 2 differ slightly from a pull on November 5. Values can be revised through late events and reconciliation until about 7 days after the end of the usage's calendar month, so even October 1 can change until about November 7. He publishes after that date.